A developer at an online tutoring business has built a Mac app in which students click a button to enter their lesson call. The button now produces an error, and students never get in. He needs to know what to inspect first.

His app uses the Zoom Meeting SDK on macOS, and the troubleshooting guide in the Zoom plugin for Claude calls this a join/start flow error. The guide names two checks that apply. The first is to validate the signature, looking at both its freshness and its role. The second is to confirm the mapping of meeting identifier and passcode.

In practice, he examines whether the signature his app supplies is fresh and has the correct role. Then he traces one lesson and confirms that the meeting identifier and passcode reaching the SDK belong to that lesson's meeting.